Stable status and zero data retention (ZDR) eligibility both apply to the Claude Messages API, Anthropic's direct model prompting interface. The eligibility covers standard API calls for generating Claude responses. It comes with one qualification: restrictions apply to the models that Anthropic designates as Covered Models. The stable status describes the Messages API itself, while message threads, a feature within it, are in beta.